To follow three helper agents drafting chapters of an employee handbook, a developer opens three connections and plans to feed all of them into the single text-assembling object that already serves the main agent.

Claude Managed Agents (beta) supports reusing the code but calls for separate instances: run one accumulator for each stream connection. An accumulator holds the live preview text built from event deltas. The accumulate-and-reconcile pattern written for the session-level stream works as written on a session thread stream:

1. On `event_start`, note the announced `id`.
2. On `event_delta`, append `delta.content.text` at `(event_id, delta.index)`.
3. On the buffered `agent.message`, match by `id`, discard the preview and render the message's content.
4. On `span.model_request_end`, close any preview left unreconciled.

The handbook tool therefore runs four accumulators, one for the session stream and one per thread stream. Each connection also opts in with its own `event_deltas[]` parameter.